On Mondays, a contracts coordinator named Leo finds a stack of inbound NDAs from the sales team. He skims each one and guesses which can move quickly and which should go to counsel, using colored flags in his mailbox.

Claude's Legal plugin has a ready-made skill for this sorting job. A skill teaches Claude how to carry out one task, and after adding the plugin Leo can run it in any chat. He attaches the incoming NDA and types:

```
/triage-nda
```

The skill rapidly triages the agreement and assigns one of three classes:

- **GREEN**: likely standard
- **YELLOW**: counsel review
- **RED**: full legal review

The class indicates how much review the NDA needs. The decision on the agreement still belongs to a lawyer.